The metric "seconds per completed task" records how long a Claude model takes to finish one whole task, counting every call it makes on the way. On Claude Platform it is the basis for ranking candidate models on latency. It is measured on an eval, a set of test tasks for the application, and reported with output tokens per task beside it. Time to first token (TTFT) and output speed can point to the wrong winner when read alone, because a faster model isn't automatically a faster task.